The marketing-claims-review skill in Anthropic's claude-for-legal product-legal plugin sorts citations drawn from model knowledge into three tiers instead of one blanket "verify" tag. `[settled]` marks stable, well-known references such as FTC Act § 5 or Lanham Act § 43(a) as a concept; these still need verifying before copy is approved, at lower priority. `[verify]` covers items like specific FTC enforcement actions, NAD decisions, state UDAP statutes, sector-specific rules, platform policies, case holdings, thresholds and effective dates. `[verify-pinpoint]` is for pinpoint citations.